**GitLab displays the token once**

GitLab reveals the value of a new token at creation and not afterward. An admin preparing GitLab access for Claude Tag should therefore save the value right away in a place where it can be fetched again. The organization's rotation policy supplies the other setting, the expiry date. Both points apply to the personal access token generated for Claude's dedicated GitLab account.